**Why do my copied sessions have "(fork)" at the end of their names, and can I pick the name myself? TypeScript Agent SDK.**

That suffix is the default. `forkSession()`, which copies a session's transcript into a new session, has an optional `options.title` parameter. When you omit it, the SDK derives a title from the original session and puts `(fork)` after it.

To choose the name, set `title` when you create the fork:

```typescript
import { forkSession } from "@anthropic-ai/claude-agent-sdk";

async function tryAlternative(sessionId: string) {
  return forkSession(sessionId, { title: "Queue-based approach" });
}
```

For forks that already exist, `renameSession(sessionId, title)` changes the title afterward. It needs the fork's UUID and a title that is non-empty once whitespace is trimmed.